**Worked example: a verification prompt during a Claude browser task**

Suppose a user has asked Claude to carry out a task with Claude in Chrome, and has an email account connected to Claude as an app. Partway through the task, a website asks for a two-step verification code. With the code-finding feature described in Anthropic's changelog of December 18, 2026, the interruption can go as follows.

1. Claude looks for the code in a connected app. Here that app is the user's email.
2. A verification code card appears, showing the code that Claude found.
3. The user picks one of the card's three buttons: **Dismiss**, **Type it instead** or **Fill in**.
4. Once the user gives their OK, Claude enters the code on the site.

One detail bears on the choice in step 3. Claude can see the codes that it finds. Anthropic ties this to the manual option: "Claude can see the codes it finds, so you can type one yourself instead whenever you'd rather."

Claude in Chrome is one of three places where code finding works. The other two are the built-in browser in Claude Cowork and the cloud browser. The user's plan affects which of these apply, because Team and Enterprise plans don't include the cloud browser. Someone on a Team plan would therefore meet this verification card in Claude Cowork's built-in browser or in Claude in Chrome.